**Q: Our feed is full of `claude_artifact_published`. That means all of those artifacts went public, right?**

Only for some of them. In the Claude Compliance API (`GET /v1/compliance/activities`), `claude_artifact_published` records a new version of an artifact. When the artifact was created in a chat, this is the action that made it publicly viewable. When it was created outside a chat, the activity is recorded on save, and that includes saves of private artifacts. For some of those artifacts it also covers edits to stored content that produce no new version. Don't treat the count as a save counter either: such edits, along with automatic saves made while a person keeps editing, may be recorded periodically for that person instead of once per save. Access changes appear separately as `claude_artifact_sharing_updated`.